**Can we re-add a revoked CA just to get our tunnel working again?**

*We revoked the certificate authority on our Claude Enterprise MCP tunnel because its private key might have leaked, and now everything is down. It's late and people are complaining. Could an Owner put it back for a day or two?*

Don't. A CA whose private key could be exposed must never be added to the tunnel again, and "could be" is enough, so you don't need proof of a leak. An intruder who holds the connect token and a certificate's private key can run a proxy that Anthropic trusts and read your requests. Possible exposure of the CA key calls for the full compromise response: archive the tunnel, then set up a new one with new tokens and a new CA.